**AWS billing plus quick access to new Claude features?**

*We call Claude through Amazon Bedrock today. We want to keep paying through AWS, but we'd like new features as soon as possible. Options?*

Look at Claude Platform on AWS. It is an alternative to Claude on Amazon Bedrock that Anthropic itself operates. Billing goes through AWS Marketplace, and feature access is typically same-day. The word "typically" matters here: same-day access is the usual case and isn't promised for every feature. Since you already run on Bedrock, you wouldn't have to work out the move from scratch, because Anthropic provides a migration guide for existing Bedrock users.